**Q: My Zoom OAuth setup is failing on what looks like a scope problem. I'm using the Zoom plugin for Claude, and I assume its scope troubleshooting page explains each error code in detail. Is that right?**

No. The "Scope Issues" troubleshooting page in the OAuth skill of the partner-built Zoom plugin, kept in Anthropic's knowledge-work-plugins GitHub repository, is only a short pointer. It gives the common Zoom OAuth error codes as a range, 4700-4741, without describing them one by one. For details on a specific code, the page sends you to the skill's error documentation, `references/oauth-errors.md`, which it calls the complete error reference. Within the plugin, the page sits at `skills/oauth/troubleshooting/scope-issues.md` and links to that file as `../references/oauth-errors.md`.